**`anthropic-workspace-id` set through middleware: client-wide coverage**

The `anthropic-workspace-id` header names the workspace for a Claude API key that isn't scoped to one workspace. When a middleware on a PHP SDK client sets it, the header applies to the whole client, and it reaches the tool runner and the Managed Agents methods too. A `workspaceID:` on a call still takes priority. Avoid the client's `extraHeaders` for this header: the tool runner and the Managed Agents methods send `extraHeaders` of their own, and those replace the client's. The middleware is registered like this:

```php
$client = new Client(requestOptions: ['middleware' => [$workspaceMiddleware]]);
```